**Three requests landed on my desk: limit each member's Claude spend, adjust how Claude is set up in Slack, and report cost by project code. Is that all one "tags" API?**

Those are three separate tools. Only the last request belongs to project tags, the Claude Enterprise beta feature that labels claude.ai projects, for example `cost_code` set to `CC-4410`, so that reports group usage and cost by that label. For a spend limit on each member, use the Spend Limits API. For Claude's settings in Slack, use the Claude Tag API. That last name causes mix-ups because it contains the word "tag", but the Slack settings it changes aren't related to project tags at all.